"Can we have refused requests retried automatically in both of our deployments?" asks the lead of an insurance quoting assistant. One deployment talks to the Claude API, and the other runs through Claude Models on Google Cloud (Anthropic managed).

The feature she wants is server-side fallback, which retries a refused request on another model inside the same API call. Both of her platforms offer it, and on both it has beta status. Requests use the beta header `server-side-fallback-2026-07-01`.

In the Python SDK, the header value goes in the `betas` list of a call in the beta namespace:

```python
import anthropic

client = anthropic.Anthropic()

stream = client.beta.messages.create(
    model="claude-opus-5-6",
    max_tokens=1024,
    fallbacks="default",
    messages=[{"role": "user", "content": "Explain what a deductible is."}],
    betas=["server-side-fallback-2026-07-01"],
    stream=True,
)
```

The model named in the request should be one that supports the feature, as `claude-opus-5-6` does.